A Rust developer wants Claude to install a crate and test a snippet, and he needs to know which hosts Claude's code can contact. When network access is enabled for Claude's code execution and file creation feature, the approved domains are:

- Anthropic: api.anthropic.com, statsig.anthropic.com
- GitHub: github.com
- NPM: registry.npmjs.org, npmjs.com, npmjs.org
- Python: pypi.org, files.pythonhosted.org, pythonhosted.org
- Rust: crates.io, index.crates.io, static.crates.io
- Ubuntu: archive.ubuntu.com, security.ubuntu.com
- Yarn: yarnpkg.com, registry.yarnpkg.com

The crates.io hosts are on the list, so his request is covered. Network access is enabled on Free, Pro, Max and Ultra plans, and Team plans default to package managers only. New Enterprise organizations start with it disabled until an owner enables it. Team and Enterprise owners can whitelist additional domains individually in Organization settings > Capabilities.